At 2:00 a marketing coordinator asks for Cowork. At 2:03 the administrator of the company's Claude Enterprise organization adds it to the custom role assigned to her group and saves. At 2:05 she writes back: "Still not there." The administrator starts to suspect a mistake and considers rebuilding the role.

A short delay is expected. Changes to custom roles on Enterprise plans may take up to 15 minutes to take effect. Members may also need to refresh their browser before the updated access appears.

The administrator should leave the role as saved, ask her to wait until 15 minutes have passed, and have her refresh the page. If Cowork is still missing then, the next thing to check is whether it is enabled at the organization level, since both the organization setting and the role setting must be on.